Prompt frames and tool call frames in Inference hooks for Claude Enterprise are the data sent to the organization's AI security server so that it can allow or deny a request. They expose three kinds of content: message text, tool calls along with their results, and text extracted from attachments. Three kinds of content never appear in them: system prompts, raw file bytes and raw image bytes.